**Assembling blocks across paused and resumed Claude streams**

When a turn spans several streamed responses under the Claude API's Resumable Messages beta, assemble the blocks one response at a time. Use all of a response's deltas, even those marked `replayed` because the paused response had returned them: "An ind" (replayed) plus "ex speeds up" (new) yields "An index speeds up". Responses are kept apart because block numbering does not carry over between them; `index` begins again at 0 each time.